Owen, a novelist on Claude Pro, prepaid $45 for $50 of extra use last week. He has been noting his sessions on paper to guess how much is left, and he is unsure which sessions count against the amount.

What Owen bought is a Claude usage bundle, a discounted pre-purchase of usage credits, and Claude tracks it for him. The bundle balance appears in his usage dashboard. It draws down as he uses Claude beyond his plan's included limits.

That tells him which sessions count. Work that fits within the Pro plan's included usage does not draw on the bundle, since bundle credits apply only once he has exceeded the plan's limits and is using usage credits. Instead of keeping notes, he can read the remaining balance in the dashboard. Bundles on Max, Ultra and Team plans work the same way.